For a weekend hackathon, a museum hands out Claude API keys to visiting teams, and someone sets a calendar reminder to delete them on Monday. Reminders get missed.

On July 8, 2026, the Claude Console added expiration for API keys and Admin API keys. When creating a key on the API keys or Admin keys page, the organizer chooses a preset, a custom duration, or **Never**. A custom duration covering the weekend replaces the reminder.

Two conditions matter here. Anthropic emails the creator before expiration for keys with a lifetime of at least 7 days, and a three-day key falls below that threshold. Existing keys were unaffected by the release, so the setting applies to keys as they are created.

To review the dates, the organizer calls List API Keys in the Admin API and reads each key's `expires_at` field.